# Troubleshooting: Claude Tag can't reach a host or repository

These entries concern Claude Tag (Claude in Slack) channel sessions. Agent Proxy is the network layer that checks the sandbox's outbound requests against admin rules.

**The host is unreachable.** In an Anthropic-hosted environment, Agent Proxy blocks any request, other than GitHub API requests and git operations, that matches nothing. An admin needs to cover the host with a credential's allowed websites, an allowed domain, or the environment's network access setting.

**The request arrives without a credential.** The match was allowlist-only. A host covered just by an allowed domain or the environment's network access setting receives the request with no credentials. Only a rule match makes the proxy attach the credential at the boundary before the request proceeds.

**A `*` domain is in place and the call still fails.** The `*` entry is allow-all egress, with limits. It admits any host only on the ports that the entry lists, and it never adds credentials. In an Anthropic-hosted environment, private and internal network addresses and cloud metadata endpoints stay blocked regardless.

**The target has a private address.** A self-hosted Agent Proxy does connect to private address ranges, which an Anthropic-hosted environment does not. It still refuses session requests to link-local and known cloud metadata addresses.

**GitHub refuses one repository.** In an Anthropic-hosted environment, a dedicated GitHub proxy limits GitHub API requests, source archive downloads, and anything in a private repository to the repositories that an admin granted to the channel. It refuses them for a repository the session doesn't have, so check the channel's grants.

**A clone worked, but API calls to the same repository fail.** Git may be able to clone a public repository that was never granted, using no credential. A successful clone therefore doesn't prove that a grant exists.